Eight months after a tenant advocacy group adopted AI rules, nobody can say who maintains them or whether they still apply now that a case management system has been linked to Claude. The closing section of the example policy in Claude Academy's nonprofit tutorial prevents this drift by naming people and setting a date:

"Policy owner: [Name, title]. Claude account Primary Owner: [Name, title]. Approved by: [ED name], [date]."

The policy owner fields staff questions, the Primary Owner is the one person holding the top role on the Claude account, and the ED is the executive director who signs. The example then commits to a review in 90 days. Two events bring the review forward: Anthropic changing how it handles data, or the organization connecting a new system that holds client information. The group's new connection would have triggered one.